Without a figure for run-to-run variation, a team searching Claude models and effort levels for lower cost cannot say whether a pass just above the quality floor is comfortable, or whether a candidate deserves promotion over the incumbent setup. The figure therefore has to exist ahead of the first probe. Teams holding earlier results files can calculate pass@k across them, and running the incumbent several more times serves the same purpose. The result is called the noise bar, and both the floor margin and the promotion rule rely on it.